`output_provisional` is a required boolean on the pulse day record, which `morning-plant-pulse` writes for each site and production day in Anthropic's claude-for-manufacturing plugin. It is true when any match behind the output totals rests on a normalization nobody has approved. When it is true, the contract says the output point in the trend carries the provisional mark, as the day's report did. Both sample days in the contract set it:

```yaml
output_provisional: true
```